Owner access (beta), which gives a Claude Enterprise custom role all of an Owner's admin permissions, can be turned on by Owners, Primary Owners, and custom roles that have Identity & Access set to "Can manage." The steps are:

1. Go to Organization settings > Roles.
2. Open the role to edit, or click "Add role" to create one.
3. On the Permissions tab, turn on Owner access.
4. Click "Save role."